An unexplained prompt cache miss can be traced to its point of divergence on twenty Claude API models, grouped here by family.

- Fable: `claude-fable-5-2`, `claude-fable-5-1`, `claude-fable-5`
- Mythos: `claude-mythos-5-2`, `claude-mythos-5-1`, `claude-mythos-5`, `claude-mythos-preview`
- Opus: `claude-opus-5-6`, `claude-opus-5-5`, `claude-opus-5`, `claude-opus-4-8`, `claude-opus-4-7`, `claude-opus-4-6`, `claude-opus-4-5-20251101`
- Sonnet: `claude-sonnet-5-6`, `claude-sonnet-5-5`, `claude-sonnet-5`, `claude-sonnet-4-6`
- Haiku: `claude-haiku-5-5`, `claude-haiku-4-5-20251001`

Together they form the supported model list for cache diagnostics, which compares each request with the previous one.